**Comparison: review mode and apply mode for a configuration cleanup tool**

A tool built on a Claude 4.6 model inspects deployment configuration files and finishes with a YAML report. It ships with two modes that differ in one prompt block.

| | Review mode | Apply mode |
| --- | --- | --- |
| Example tag | `<do_not_act_before_instructions>` | `<default_to_action>` |
| Default behavior | Leaves files unchanged unless clearly instructed | Implements changes instead of only suggesting them |
| Ambiguous request | Gives information, research and recommendations | Infers the most useful likely action and proceeds |
| When edits happen | Only on an explicit user request | When Claude infers that the edit is intended |

Apply mode places this text in the system prompt:

```text
<default_to_action>
By default, implement changes rather than only suggesting them. If the user's intent is
unclear, infer the most useful likely action and proceed, using tools to discover any
missing details instead of guessing. Try to infer the user's intent about whether a tool
call (e.g., file edit or read) is intended or not, and act accordingly.
</default_to_action>
```

Neither mode can shape the report with a prefill, meaning a partial assistant message such as an opening YAML key. Claude 4.6 and later models and Claude Mythos Preview return a 400 error for a prefill on the last assistant turn. The first thing to try is describing the report structure in the prompt, because newer models can reliably match complex schemas when told to, especially when the code retries. The structured outputs feature, designed specifically to make Claude's responses follow a given schema, is the other option.